**Q: Brand new here. I just installed the productivity plugin from anthropics/knowledge-work-plugins. Am I right that `/productivity:update` isn't the first command to run?**

You're right. The first step of the `update` skill tells Claude to load your current state by reading `TASKS.md`, the plugin's markdown task list, and the `memory/` directory, where information about your workplace is stored. If those don't exist, the skill has Claude suggest running this first:

```bash
/productivity:start
```

According to the plugin's README, the start command initializes tasks and memory and opens the dashboard. Once those files are in place, `update` has something to sync, triage and check for gaps.